**Troubleshooting: errors from Set Workspace Rate Limits**

This entry covers `POST /v1/organizations/workspaces/{workspace_id}/rate_limits/{rate_limit_id}` in Claude Platform's Rate Limits API. The request sets or clears a workspace's overrides for one rate limit group through a `limits` array of `{type, value}` entries. It isn't available on Claude Platform on AWS.

**You received a 400.** Either the request is invalid or the workspace is archived. One cause of an invalid request is copying a limiter type out of a list response: the list endpoints return some types, `enqueued_batch_requests` among them, that can't be set. Validation covers the entire request before any write, so a single bad entry means none of the entries were applied. Clearing is more permissive than setting, because any settable type can be cleared with `null` on a `model_group`, `web_search` or `batch` group.

**You received a 404.** The workspace wasn't found, or `rate_limit_id` names a group that this workspace can't use. While checking the ID, confirm that it is the top-level `id` of the entry returned by the organization rate limits endpoint. The `rlg_` identifier nested under `group` is not the value to pass.

**The request was valid but returned an error partway.** After validation, entries are applied one by one. When one fails, the earlier ones remain in place, leaving the workspace partly updated.

**Is a retry safe?** Yes. Every entry writes or removes an absolute value, so repeating the request is harmless to your own changes. If a colleague or another job changed one of the named limiter types since your first attempt, the resend overwrites that change.